Halfway through reading a summary of his week, a freelance wedding photographer sees the text cut off and a login failure message appear where his email alerts should be. His first thought is that the whole tool is broken. Anthropic's small-business plugin anticipates this reaction in the `gotchas.md` file of its business-pulse skill, which builds a business briefing called the pulse. The file describes Gmail auth as "intermittently flaky." It warns that surfacing a raw auth error in the middle of the pulse looks broken and breaks the owner's trust in the skill. Its Bad example shows Claude printing "Error: Gmail authentication failed. Please re-authenticate." and then either stopping the output or leaving the raw error in the Watch List section. The owner sees a broken tool instead of a useful briefing.